After a coworker on a Claude Team or Enterprise plan shares a skill directly with you, Claude normally can't use it until you switch it on yourself. Open your skills list, locate the skill and flip its toggle. The choice is reversible: you can switch it off whenever you like, or delete it from the list if you have no use for it. Enterprise is the exception to the off-by-default rule, since some shared skills there arrive enabled. The heading to look under in the skills list is **Shared with you**.